An admin on a Team or Enterprise plan who looks for a switch to stop Claude from asking users for login details won't find a dedicated one. Turning off a browser, either Claude in Chrome or the built-in browser, is what prevents Claude from making that request in that browser. If a task begins on claude.ai or in the Claude app, the request also depends on Claude Desktop for macOS or Windows. The feature that works this way is the secure sign-in form.